A team lead at a logistics company is writing a one-page guide for new hires who use Claude Code. His draft says only "let Claude run, or make it ask", and he suspects there are more choices than two.

There are six. Claude Code calls them permission modes, and each draws a different line between what runs freely and what needs the user's sign-off:

- Manual runs only reads without prompting.
- Accept edits also runs file edits and common file system bash commands.
- Plan researches and proposes changes without editing anything.
- Auto accepts everything, with a separate classifier model reviewing most actions first.
- Don't ask allows file reads inside the working directories and pre-approved tools, and auto-denies anything that would prompt.
- Bypass permissions skips all checks and belongs only inside an isolated container or virtual machine.